**Getting data in a fixed shape from Claude Code**

A script may want function names as an array of strings instead of prose. This `claude -p` command asks for an object with a required `functions` array:

```bash
claude -p "Extract the main function names from auth.py" \
  --output-format json \
  --json-schema '{"type":"object","properties":{"functions":{"type":"array","items":{"type":"string"}}},"required":["functions"]}'
```

The reply includes metadata about the request (session ID, usage) and holds the data under `structured_output`, a field that is missing when no valid structured output was produced. Two flags work together to do this in Claude Code: `--output-format json` and `--json-schema`, whose value is the JSON Schema definition.